**Linux. HTML file lives at `/net/nas/page.html`. Claude Code won't publish it as an artifact. Workaround?**

Mount the share at a directory and publish from there. `/net/<host>/page.html` is an automount path that names a network host, so Claude Code refuses it with `Not published: that file is on a network share` and doesn't read the file.

On macOS or Linux, mount the share at a directory such as one under `/mnt` or `/Volumes`, then ask Claude to publish the file using that mounted path in place of the `/net` one. Copying the file into a folder on a local disk and asking again also works.